**What Claude Code does on its own to hold down token costs**

A larger context means more tokens processed, and in Claude Code that means higher cost. Two built-in behaviors work against this automatically. Content that repeats, a system prompt for example, costs less, and this is the work of prompt caching. A conversation history that grows close to the auto-compact window gets summarized, and that behavior is called auto-compaction.